Six plans were covered when Anthropic launched a Research Preview for managing Claude Code sessions on May 11, 2026: Pro, Max, Ultra, Team, Enterprise and Claude API. Users on those plans opt in with this command, and their usual rate limits still apply:

```
claude agents
```

The feature released on these terms is agent view.